**I run the help desk. Once our HIPAA configuration is on, what will tickets look like from people on an outdated Claude Code or Claude Desktop?**

The symptom depends on the app. In Claude Code, each request fails with an `API Error`, and the message names both the minimum version and the version that the developer is on. In Claude Desktop, an **Update required** dialog appears and tells the developer to update Claude Desktop in order to keep using the **Code** tab.

Both happen because Anthropic's servers reject older versions for organizations with the HIPAA configuration, a Claude Enterprise setting tied to a Business Associate Agreement (BAA). The fix is to update. The requirements are Claude Code v2.1.285 or later and Claude Desktop v2.19675.0 or later, and Anthropic raises them over time.